`/commit-push-pr`, a slash command in Anthropic's commit-commands plugin, ends its task list with a rule on how Claude must respond. After the four steps of branching, committing, pushing and opening a pull request, item five reads: "You have the capability to call multiple tools in a single response. You MUST do all of the above in a single message. Do not use any other tools or do anything else. Do not send any other text or messages besides these tool calls."